Kofi has two Claude Code windows open, one on a backend service and one on its mobile client. Whenever an endpoint changes, he copies a summary from the first window and pastes it into the second.

The built-in `SendMessage` tool in Claude Code can carry that note for him. It sends a message to three kinds of recipient: a teammate in an agent team, a subagent that Claude resumes by agent ID or name, or one of your other Claude Code sessions. Kofi's case is the third, so he can ask Claude in the backend session to message the mobile session. A companion tool, `ListAgents`, which backs the `/list-agents` command, lists the agents and sessions that Claude can message. `ListAgents` appears only in sessions where cross-session messaging is enabled.